**Q: Terms or no terms? Give me the decision rule for finishing EFS setup on Claude Platform.**

Start from what your company needs out of the Enterprise Frontier Safeguards (EFS) application:

- **EFS (in beta):** accept the terms.
- **Enterprise Data Controls:** accept the terms.
- **Only the data retention exemption:** acceptance isn't needed.

The exemption lets an organization that already has Legacy zero data retention use supported Covered Models, the models that require data retention, under that arrangement. Eligible organizations marked **Internal use** receive it whether or not you accept, so the exemption alone is no reason to accept.

Make the decision before you open the setup flow in the Verification Portal. Your company can't undo acceptance itself, while a company that finishes without the terms can accept them later.